The cold-start-interview skill in Anthropic's corporate-legal plugin includes a question about deal-specific threshold differences in its `--new-deal` setup, the short interview run when a live M&A deal starts. Review thresholds can shift with the size of the transaction, and the skill gives one example: "a $50M deal may review smaller contracts than a $1B deal". The plugin is published in the claude-for-legal GitHub repository.